Twice last month, designers at an e-learning publisher asked Claude in Slack to fix a new course's code and found that nobody had added the repository to its access list. Each course gets its own repository in the `brightpath` GitHub organization.

One wildcard entry removes the manual step. In a Claude Tag Bundle (the setup attached to Slack channels or workspaces), an `owner/*` entry in the write access list, `repositories`, covers every repository that the GitHub App reaches in that organization, including ones the App reaches later.

```json
{
  "repositories": ["brightpath/*"]
}
```

The limit is the App's reach, which is the set of repositories that its installation covers. The entry grants write access, and the read-only list doesn't take wildcards. The Claude Tag API is a beta for Claude Enterprise organizations only.